**Question:** We deploy our Claude Enterprise MCP tunnel with Kustomize under the install name `tunnel-east`. No Helm anywhere. Which compromise instructions do I follow?

**Answer:** Follow the Helm instructions wherever `kubectl apply`, which includes Kustomize, has none of its own. Argo CD installs work the same way.

Unless a step says otherwise, Helm commands assume `values.yaml` and the name `mcp-tunnel`. Because your install has another name, put `tunnel-east` in place of `mcp-tunnel` in every step and command, including those on linked pages. For example:

```bash
kubectl -n tunnel-east get pods
```

Docker Compose installs have their own default: their commands run in the install's deployment directory.